**Sessions with an on-premises repository never start**

A firmware team keeps most code on github.com and one hardware library on GitHub Enterprise Server. Since their administrator, Ines, stopped supplying git credentials and let Anthropic handle git on the Claude Code self-hosted runners, every session that includes the library fails before it begins.

The cause is a limit of the Anthropic git proxy (`--use-anthropic-git-proxy`). Anthropic serves a session only when all of its repositories are on github.com, and the proxy doesn't support GitHub Enterprise Server yet. On a runner with the proxy on, one repository on another git host makes the session fail to start, even if the rest are on github.com.

Ines should turn the proxy off for that environment's runners and give them their own git credentials, which work with any host. Self-hosted environments are in public beta on Team and Enterprise plans.